The Legal Clinic plugin in the Claude marketplace lists the following skills among its contents: `build-guide`, `client-comms-log`, `client-intake`, `client-letter`, `cold-start-interview` and `customize`. In that order, they help a supervisor author a practice-area guide, log client communications, run structured intake, produce routine client correspondence, carry out the professor's one-time clinic setup, and change the clinic profile afterwards.